**Who handles what when a CI script calls Claude through WIF**

Under Workload Identity Federation (WIF), a GitHub Actions job authenticates to the Claude API without an API key. The work splits among three parties.

*The workflow* fetches GitHub's OpenID Connect (OIDC) token, a JSON Web Token (JWT), and saves it at the path named by `ANTHROPIC_IDENTITY_TOKEN_FILE`, such as `/tmp/gha-jwt`. This GitHub-issued token is good for roughly 5 minutes from issuance.

*The Anthropic SDK* picks up from that file. A client constructed with no credentials reads the JWT and exchanges it when the first request goes out. What comes back is a second, distinct credential: the Anthropic access token. The SDK caches it and refreshes it automatically ahead of expiry, and each refresh reads the file again.

*Your application code* has no authentication duties. With the Python SDK installed by `pip install anthropic`, the entire script can be:

```python
import anthropic

client = anthropic.Anthropic()

message = client.messages.create(
    model="claude-opus-5-6",
    max_tokens=1024,
    messages=[{"role": "user", "content": "Hello, Claude"}],
)
print(next(block.text for block in message.content if block.type == "text"))
```

The empty constructor takes its configuration from five variables in the job environment: `ANTHROPIC_FEDERATION_RULE_ID`, `ANTHROPIC_ORGANIZATION_ID`, `ANTHROPIC_SERVICE_ACCOUNT_ID`, `ANTHROPIC_WORKSPACE_ID` and `ANTHROPIC_IDENTITY_TOKEN_FILE`.

One duty stays with the workflow after handoff. The SDK rereads the file, but the workflow is what writes it. In a job that runs past the access token's lifetime, the file has to hold a current GitHub token when a refresh happens.